**Recording company, benefits and pay details for the HR Plugin**

A company's name, location and size are recorded as `company`, `headquarters` and `employeeCount`. Health insurance, time off and parental leave go inside `benefits` as `healthInsurance`, `pto` and `parentalLeave`. Currency, equity type and vesting sit inside `compensation` as `currency`, `equityType` and `vestingSchedule`, shown in this excerpt with the template's sample values:

```json
"compensation": {
  "currency": "USD",
  "equityType": "RSU / Options",
  "vestingSchedule": "4 years, 1 year cliff"
}
```

All of these fields belong to the `settings.local.json` template of Anthropic's HR Plugin.